# Review checklist: what to ask about a modernization result

These questions draw on trials reported for Anthropic's code-modernization plugin for Claude Code, whose `modernize-verify` command re-checks a build independently.

**1. Who did the checking?** In the AngularJS RealWorld trial (AngularJS 1.5 to React and TypeScript), the rewritten articles service had 166 tests, but the build step was its only checker; no separate verification ran. JPetStore, a Java and JSP application rebuilt as a REST API, did get an independent check, and it returned NOT PROVEN.

**2. What was the new code compared against, and were differences explained?** RealWorld's 29 comparison cases used recorded responses of the real API. Twenty-three were identical, 6 differences were approved as deliberate, and none was left unexplained. For JPetStore, 6 of 24 new comparisons with the old application came out different.

**3. Did the tests covering critical rules run?** RealWorld had 5 critical rules among its 79. The JPetStore run exposed a flaw in the proof step, which had treated skipped tests as covering a rule. It now marks five of JPetStore's six critical rules as named only by tests that did not run.

**4. What did the architecture review catch?** On JPetStore it raised two blockers: an order confirmation that could not be replayed safely, and cart updates that were lost under parallel requests. Both were designed out, and the verdict was NOT PROVEN nonetheless.

**5. Has a person set the scope of inputs?** From the AWS CardDemo trial, where successive checks kept finding differences between the COBOL and the Java, the plugin's README concludes that such a loop stops when someone decides which inputs are in scope. The verify command now reads this from the intent given to the front-door `modernize` command.